SEP-1850, accepted on 2025-11-28, tells the author of a Model Context Protocol (MCP) proposal (an SEP) what to do once the pull request number is known. The author amends the commit so that the draft file, which used `0000` as a placeholder, is renamed, and updates the header to match:

```
File name: {PR-number}-{slug}.md
Header:    SEP-{PR-number}
           PR: #{PR-number}
```

The rename and the header edit both use the number of the pull request that introduced the file.